**Our team keeps asking how our approach to things like auth compares with what everyone else does. Can a Claude Code slash command handle that kind of question?**

The command-development skill in Anthropic's plugin-dev plugin includes a `/research` example built for this, stored at `.claude/commands/research.md`:

```markdown
---
description: Research best practices for topic
argument-hint: [topic]
model: sonnet
---

Research best practices for: $ARGUMENTS
```

You would run it as `/research API authentication patterns`, and `$ARGUMENTS` carries the topic. Claude is told to cover four areas. The first is the current state, meaning how the project handles the topic now. Industry standards come second, followed by a comparison of the project's approach with those standards, including gaps. Recommendations come last, with concrete action items, priority and effort estimates, and resources for implementation.